**Test setup** is a button in the Claude Console's **Connect storage** dialog that has Anthropic check an Amazon S3 bucket for Enterprise Frontier Safeguards (EFS, in beta) customer-owned storage. It doesn't read the permissions or the trust policy of any IAM role. If you created the roles with your own tooling, go through every role and compare its permissions and its trust policy with the CloudFormation template yourself.